Results from a Claude batch (Messages API requests run asynchronously) do not repeat the request that produced them. Anyone who plans to resend refused requests to another model therefore has to hold on to the original prompts. The link between a stored prompt and its result entry is `custom_id`. In Python, with a `prompts` dictionary keyed by those IDs, such as `"question-1"`, the expression `prompts[entry.custom_id]` recovers the prompt for a result `entry`.